**OpenTelemetry export in Claude Desktop on 3P**

The OpenTelemetry export is a connection from Claude Desktop on third-party (3P) to a collector that belongs to the organization. It serves organizations that want to keep their own audit trail. The export is off until the organization sets it up, which makes it the reverse of the crash reports and product analytics that the app sends to Anthropic by default.